`details.plugin_id` on a `503` `registration_pending` error from `POST /v1/organizations/plugins` identifies a plugin that was created although its registration did not complete. Do not resend the create request. Upload the same files as a version of that plugin. For any other `5xx` from this Claude Enterprise Plugins API endpoint, the plugin might have been created, so find out whether the upload was stored. Automated pipelines should also allow for the SDK sending a failed upload again by itself.